Claude Cowork, Anthropic's capability for completing tasks across a user's files and tools, is now part of Claude itself. A user simply asks for what is needed, and Claude brings in Cowork's capabilities automatically whenever the task calls for working with that user's files. The change does not yet apply everywhere: Anthropic notes that some organizations still have Claude Cowork as a separate product.